Attack success rates of 100%, using prompts that transfer across multiple model families, can be reached by algorithmic approaches, according to research that Anthropic cites in "Zero Trust for AI Agents." The attacker's aim is to override system instructions with a crafted input. That input might state the override outright, be encoded in Base64 or hexadecimal to slip past filters, or carry an adversarial suffix that a person reads as nonsense but that sways the model's output. The guide calls this class of attack direct prompt injection.